A freelance web developer named Tomás is adding per-project options to a Claude Code plugin. He has two questions: where the options should be saved, and whether he can leave a note for the next person alongside them.

The examples in the plugin-settings skill of the plugin-dev toolkit answer both. A plugin's settings file lives at `.claude/<plugin-name>.local.md`, so a plugin called my-plugin uses `.claude/my-plugin.local.md`. The file has two parts. At the top is YAML frontmatter, a block of key-value settings placed between two `---` lines. Below it is a markdown body with human-readable notes or instructions.

```markdown
---
enabled: true
mode: standard
---

# My Plugin Configuration

Plugin is active in standard mode.
```

Tomás puts his values between the `---` markers and writes his note in the markdown underneath, so one file holds both.